**Authorization server metadata for workload authorization grants**

RFC 8414 or OpenID Connect metadata is required from an authorization server that accepts workload authorization grants, the JWTs signed by a self-hosted Claude Managed Agents deployment. The server serves it with no redirect, and it contains:

- the exact `issuer`;
- the JWT bearer grant type in `grant_types_supported`;
- an `https` `token_endpoint` with no query.

A token endpoint on a private address must share the host of the issuer URL.